A plumber with no ad connector (a link between Claude and his ads account) wants advice on his campaigns and asks what he needs to send.

The ad-manager skill in Anthropic's Small Business plugin models a short, specific request for this case:

```
In your ads platform: export the last 30 days as a CSV,
broken down by campaign. Send me that file and I'll have the read and the
recommended changes back to you, with the exact clicks to make each one.
```

His part is to pull the last 30 days from the ads platform as a CSV file, split by campaign, and send it. Claude's part is to return its read of the account and its recommended changes, along with the exact clicks for making each one. The skill treats this as the same analysis a connected account would get.